**Updating alerts after the runner's log text changed**

Alerts that match text in the logs of a Claude Code self-hosted runner needed a review after December 10, 2026, because version 2.1.345 changed some of those lines. Operators were told to look for `RefreshToken call:` and `IssueSessionToken call:`. For detecting that a runner has exited, the text to match is:

```
account workload drained
```